A bioinformatician never ran his research assistant on a laptop; it lived on the institute's remote server, and now he wants those projects in his online account. Work from the standalone Claude Science app on a remote server can be added to Claude by way of his own computer. First he stops the app on the server:

```
claude-science stop
```

Then, if his institution's data policies allow it, he copies the **orgs** folder from the app's data folder on the server (`.claude-science` in the home folder, unless another location was chosen) to his computer. At claude.ai/move-claude-science he follows the usual steps, chooses the copied folder, and picks the projects. On Team and Enterprise, an admin may need to allow adding app work first.